Thinking, citations and structured outputs are three Claude features that Amazon Bedrock's `bedrock-runtime` endpoint supports. This is the Bedrock endpoint that offers the `InvokeModel` and `Converse` APIs with AWS event-stream encoding. Although it lacks a number of Claude Platform capabilities, such as server-side tools and the Files API, these three are not among the gaps. An application that uses any of them can keep doing so when it calls Claude on `bedrock-runtime`.